`AnthropicCredentials.Resolve` accepts a `profile` argument in the Anthropic C# SDK v13, the release for Claude API version `2026-10-21`. With that argument, it returns the named profile's credentials when `ANTHROPIC_API_KEY` or `ANTHROPIC_AUTH_TOKEN` is set in the environment. The explicit profile takes priority over both variables, in line with the v13 rule that a credential chosen in code is used and the environment is ignored.

```csharp
AnthropicCredentials.Resolve(profile: "name")
```